During design review, a colleague asks whether the Claude API already offers something for the problem at hand, and whether it is available where the team plans to run. Both questions are settled by one list that pairs every Claude Platform feature with its purpose and its availability. That list lives at `https://platform.claude.com/docs/en/build-with-claude/overview.md` and is called Features Overview.